Two agents on Rohan's team disagree about a message that mentions a charge on a bill. One files it as a question, the other as a complaint, and the category names alone don't settle it. Rohan expects Claude to face the same ambiguity.

Written class definitions draw the line. The Claude Cookbook guide "Classification with Claude" (May 19, 2024) gives every category a short list of the questions, requests, complaints or inquiries that it covers. Billing Inquiries includes questions about invoices, charges, fees and premiums. Billing Disputes includes complaints about unexpected or incorrect charges and requests for refunds or premium adjustments. General Inquiries receives tickets that don't fit neatly into other categories. These definitions go into the classification prompt along with the query and retrieved examples. Rohan can write similar lists, so that a refund request clearly counts as a dispute.